**Q: My parser expects a thinking block in every Claude Sonnet 5.5 response, since I turned thinking on. On some requests the block just isn't there. What am I doing wrong?**

Your request may be fine; the expectation is the problem. Extended thinking on Claude Sonnet 5.5 (`claude-sonnet-5-5`) is adaptive, which means that the model decides how much to reason for each request. It can decide that a prompt needs no thinking at all, and then the response simply has no `thinking` block.

This is most likely on easy prompts and at lower effort, the level that you set with `output_config={"effort": ...}`. In the Anthropic Python SDK, check each block's type instead of assuming that a thinking block exists:

```python
for block in response.content:
    if block.type == "thinking":
        print(block.thinking)
    elif block.type == "text":
        print(block.text)
```